Halfway through reorganizing a translation agency's project files, the agent goes silent. Nothing has crashed, and the developer is puzzled because the tools were configured with `permission_policy: { type: "auto" }`, which she took to mean "never stops".

In Claude Managed Agents, `auto` can still pause. When an `agent.tool_use` or `agent.mcp_tool_use` event has `evaluated_permission === "ask"`, that call is waiting for the client to decide. Two situations produce it: the `always_ask` permission policy, and the `auto` policy when no determination was made. Her loop over the beta event stream in the Anthropic TypeScript SDK therefore needs a branch for both event types:

```typescript
case "agent.tool_use":
case "agent.mcp_tool_use":
  if (event.evaluated_permission === "ask") {
    // paused: send a user.tool_confirmation event
  }
  break;
```

The confirmation carries a `result` of `"allow"` or `"deny"`. If nobody is watching the run, the answer is `deny`.